Felix, a hobbyist building a trivia bot for his pub quiz night, created an Anthropic API key in the Claude Console, closed the window to make tea, and came back planning to look the key up again.

The Claude Console shows the full API key only once, at the moment it is created, so it has to be copied then. Since Felix didn't copy it, the fix is to make a new one. He opens the API keys page, clicks Create key, fills in the dialog, and this time copies the key before leaving the screen. Before running his bot he also checks the Billing page, because requests fail while the account has no credit.